`max_tokens` should in practice sit far above the thinking budget when Claude's extended thinking is enabled, not just one token over it. The thinking budget is the maximum number of tokens Claude can use for reasoning. The Claude Academy course "Claude with Google Cloud's Vertex AI" gives an example: a budget of 1024 with `max_tokens` of 4000 allows up to 1024 tokens for thinking and up to 2976 tokens for the actual response.